The legal-response skill in Anthropic's Legal Productivity Plugin, which drafts templated replies to common legal inquiries, opens its workflow by having Claude identify the inquiry type. The type normally arrives as the argument in `/legal-response [inquiry-type]`, for example `nda` or `subpoena`. If the user supplies no type, or one that is ambiguous, the skill tells Claude to show the available categories and ask which kind of response is needed.